**Must I loop over every Slack channel to change how Claude acts, or can I set something once higher up?**

You can work at either level. The Claude Tag API, in beta for Claude Enterprise organizations, changes how Claude behaves in a single Slack channel or in a whole workspace. A channel inherits from its workspace according to each setting's own rule. A workspace could store "Keep answers brief." as its instructions, and a channel's instructions would add to that. A channel can also turn Claude on while its workspace keeps Claude off.

Claude Tag, which is Claude working as a Slack teammate, also has channel and workspace rules covering setup, removal and Enterprise Grid. Two to know early: setup doesn't add Claude to the channel in Slack, and removal can't be undone.